Jonas is writing a chat interface that shows Claude's reply as it arrives. His code glues every incoming fragment onto one long string, and he cannot tell which part of the response a fragment belongs to.

The `index` field in a streamed Claude API response answers that question. A response consists of content blocks, and streaming delivers text in small pieces called text deltas. According to a reference answer in the Claude Cookbook's retrieval augmented generation (RAG) guide (July 2, 2024), `index` identifies which content block a text delta applies to. The client can then track and update that specific block.

Jonas should keep a separate buffer per `index` value and append each delta to the matching buffer. The guide also noted that a `content_block_delta` event could contain either a `text_delta` or an `input_json_delta`.